**Getting JSON from a tool-using agent in TypeScript**

Sofia writes a Node script that asks an agent to count TODO comments, and she has been calling `JSON.parse` on whatever text comes last. Some runs end in prose, and the parse fails.

The Claude Agent SDK's structured outputs return validated JSON that matches her schema. In TypeScript she imports `query` from `@anthropic-ai/claude-agent-sdk`, sets `outputFormat`, and reads data only from a result message that passes four checks: its type is `result`, its subtype is `success`, `is_error` isn't set, and `structured_output` is present.

```typescript
import { query } from "@anthropic-ai/claude-agent-sdk";

const todoSchema = {
  type: "object",
  properties: { total_count: { type: "number" } },
  required: ["total_count"]
};

try {
  for await (const message of query({
    prompt: "Count the TODO comments in this codebase",
    options: { outputFormat: { type: "json_schema", schema: todoSchema } }
  })) {
    if (message.type === "result" && message.subtype === "success" && !message.is_error && message.structured_output) {
      console.log(message.structured_output);
    }
  }
} catch (error) {
  console.error(`Session ended with an error: ${error}`);
}
```

The `catch` is there because a single-shot `query()` throws after yielding an error result.